**Q: Writing error handling for Managed Agents workflow runs. What failure kinds can a run report?**

Each workflow run error in the Claude Managed Agents API (beta) has a `type` and a `message`. Branch on `type`:

- `timeout_error`: the run reached its time limit.
- `program_error`: the plan, a program the agent wrote, failed, or the server refused it.
- `thread_limit_error`: the run exceeded the limit on the number of threads a run can create.
- `unknown_error`: a failure with no type of its own.

On a `timeout_error`, the `message` is a short explanation written by the server, and it never contains content from the run or its agents. A fifth type, `max_workflow_runs_error`, means no run was created at all, and only the `workflow_run.error` event carries it.